`team_chat:update:message_emoji` is the granular OAuth scope that the Zoom Team Chat endpoint React to a chat message lists. In the same Chat Messages table, `team_chat:update:message_status` goes with Mark message read or unread, and `team_chat:read:thread_message` goes with Retrieve a thread. Each of the three also appears with an `:admin` suffix. The table is in `granular-scopes.md`, the endpoint-to-scope reference in the Zoom plugin of Anthropic's `knowledge-work-plugins` repository.